**anthropics/claude-for-legal**

`anthropics/claude-for-legal` is a GitHub repository organized as a Claude Code plugin marketplace. It contains twelve first-party legal plugins, among them `commercial-legal` and `privacy-legal`, along with one vendor plugin, CoCounsel, and five managed-agent cookbooks. According to the repository's CLAUDE.md, the guidance file for people working on it, most of the work involves editing prompt content (skills, agents and hooks), plugin metadata or cookbook config. Application code is not where most changes happen.